Suppose a team logs, for every streamed conversation turn, which Claude model produced the reply. If their requests set `"fallbacks": "default"`, the refusal's category picks the replacement model after a safety classifier refusal, and Anthropic can change that routing, so the answering model cannot be assumed in advance. Streaming with the Claude API's server-side fallback beta lets the application find the model that actually answered. The `"default"` value requires the `server-side-fallback-2026-07-01` beta; `server-side-fallback-2026-06-01` returns a 400 error for it.